Failed starts in a Zoom Video SDK for Web app can be reduced by holding back the join call, `client.join(...)`, until diagnostics have passed a policy check. The app first tests the browser, device and network, then evaluates a policy of `allow`, `warn` or `block`, and joins only if the policy allows it. This pre-join step is optional, though the Zoom plugin's `video-sdk/web` skill for Claude recommends it for reliability. The tool it names for the diagnostics is the Zoom Probe SDK.